A bakery owner in a market town has one physical shop and wants to start selling gift boxes online. He wonders whether he needs one system for the counter and another for the web, and whether a platform used by large brands would suit a business his size.

Shopify is a commerce platform that covers both cases. It lets people start, run and grow a business through online stores, brick-and-mortar locations and everything in between. Its users number in the millions of businesses worldwide and range from first-time entrepreneurs to enterprise brands, as Anthropic's case study on the company describes it. The baker, with a shop floor and a new online channel, sits somewhere along that range. The same case study covers Sidekick, the Claude-powered commerce assistant that Shopify built for its merchants.